**Storing history after a turn with both web fetch and my own tool**

*I'm fairly new to the Claude API. One question from my user produced two responses with my tool result in between. What do I put in the history for the next question?*

Keep all of it in `messages`, in the order it happened. A turn mixing a server tool (run by Anthropic) with a client tool (run by your code) adds three entries:

1. The first response, as an `assistant` message.
2. Your `user` message holding the `tool_result` blocks.
3. The next response, as another `assistant` message.

This is how you accumulate any tool-use exchange. For a server tool that Claude called directly, the first assistant message holds the `server_tool_use` call and the second holds its result.